**`container` in a Claude Messages API response**

`container` is a field of the `Message` object returned by `POST /v1/messages`. It gives information about the container used in the request, and it is non-null if a container tool, such as code execution, was used. The object has three fields:

- `id`: the string identifier of the container used in the request.
- `expires_at`: a date-time string giving the time at which the container will expire.
- `skills`: an array of the skills loaded in the container, or null.